The technical lead at a small agency maintains a puzzle game made in Unity, a shop app written in Flutter and a client's booking website. She wonders whether one tool can add notifications to all three. The OneSignal plugin for Claude Code covers each of them. It supports ten kinds of project: web, iOS, Android, React Native, Expo, Flutter, Cordova, Ionic, Capacitor and Unity. The plugin onboards an app onto OneSignal, and Claude detects the platform from the project it is pointed at, so she can take the game, the shop app and the website in turn. For each one, the plugin installs and initializes the OneSignal SDK, sets up push credentials and sends a real test notification.